Retention horizons in the Compliance API are the limits on what an integration can still retrieve later, and there are six of them. They cover Activity Feed records; chat, file and project content; local session transcripts, from sessions on users' machines; remote session transcripts, from sessions in the cloud, other than Claude Tag; Claude Tag session transcripts; and content hard-deleted through the Compliance API. The last category is not retained at all, because that deletion is permanent.